Compare two pairs of time spans when planning how long Compliance API data must stay reachable. First, does eDiscovery reach further back than your organization's claude.ai content-retention policy? If so, chats and files have to be copied out before their window closes. Second, does an audit or legal hold extend past 6 years? Then Activity Feed pages and the transcripts of local sessions, which run on users' machines, go into your own store at ingestion time. Both answers lead to the export-and-archive approach.